Backend developer Lena spent a week debugging a build script and opened a fresh chat in the Claude app for nearly every error message. Now she wants to clear them out together, but from inside an open conversation she only finds a way to remove that one chat.

Deleting several conversations at once happens in a different place: Recents, the list of her conversations. To get there, Lena hovers over the left side of the window and selects "View all". From Recents, she hovers over each debugging chat, checks the selection box that appears, and clicks "Delete Selected". Clicking a conversation's name at the top of the screen handles an individual conversation, while the bulk route begins with the hover on the left side and "View all".